A `totalExpenses` value of 0 in the response from `profit_loss_quickbooks_account` cannot be trusted, because that field reports 0 even against real rows. The usable figures are in the rows or in `monthlyBreakdown`, so those are what Claude is to read when fetching QuickBooks invoice line items, and the summary fields are never to be read. This warning appears in the content-strategy skill, which is part of Anthropic's Small Business plugin.